**The `amount` parameter when approving a spend limit increase request**

`amount` is a body parameter of the Claude API's Approve Spend Limit Increase Request endpoint (`POST /v1/organizations/spend_limit_increase_requests/{spend_limit_increase_request_id}/approve`). It carries the new per-user spend limit for the requester. The value is a string that holds a non-negative integer in the currency's minor units, which are cents for USD. The body below therefore sets a limit of $500.00:

```json
{
  "amount": "50000"
}
```